Before announcing a new tool to forty account executives, a sales enablement manager is drafting a short note on where people should go to work with their Salesforce pipeline inside Claude. Some of the team prefer the browser, and others keep the desktop app open all day.

Her note concerns Salesforce in Claude, the Salesforce-built plugin that brings Salesforce data and workflows into Claude. It currently works in two places: chat and Claude Cowork, on web and desktop. Both the browser users and the desktop users are therefore covered. She should also mention that the plugin is in beta, available on all paid Claude plans for organizations that Salesforce approves through its beta sign-up, and that members can turn it on only after the admins finish their setup steps.